"Clicks consistently offset in one direction" is a symptom diagnosed in Anthropic's May 13, 2026 computer use best-practices guide for the Claude 4.6 family and Opus 4.7. The likely causes are `display_width_px` / `display_height_px` values that don't match the image sent, a screenshot above API limits being silently downscaled, or an image placed before the text. The guide suggests matching display dimensions exactly to the resized screenshot, not the native resolution; moving the instruction ahead of the image; and pre-downscaling to 1280x720 or using `compute_max_api_fit`:

```python
import math

# 1568 for 4.6 family, 2576 for Opus 4.7
MAX_LONG_EDGE = 1568

# 1.15MP for 4.6 family, 3.75MP for Opus 4.7
MAX_PIXELS = 1_150_000

def compute_max_api_fit(native_w: int, native_h: int) -> tuple[int, int]:
    """Compute the largest resolution that fits API limits while preserving aspect ratio."""
    aspect = native_w / native_h
    h_from_pixels = math.sqrt(MAX_PIXELS / aspect)
    w_from_pixels = h_from_pixels * aspect

    if native_w >= native_h:
        w = min(w_from_pixels, MAX_LONG_EDGE)
        h = w / aspect
    else:
        h = min(h_from_pixels, MAX_LONG_EDGE)
        w = h * aspect

    w = min(w, native_w)
    h = min(h, native_h)
    return int(w), int(h)
```